Last month the plant installed a new laser cutter, and its output now shows up in the exports. The production planner set up the floor map before it arrived and wants to know where it will appear. In the floor view of Claude for Manufacturing's daily-production-report skill, an asset added after the layout was confirmed is not placed on the schematic. It is listed beneath it, under *Not on the floor plan*, with the words "new since the layout was confirmed". The floor view is the plant floor redrawn with each machine's figures in position, and this listing keeps a stale layout from silently hiding a recently added machine. To get the cutter drawn, the planner treats it as a changed floor: a new setup turn, `Layout version` increased by 1, and the layout confirmed again.